Two siblings want generative art for their shops. One sells houseplants and likes things that seem to grow. The other repairs clocks and loves exact proportion. Anthropic's algorithmic-art skill, in the anthropics/skills repository, has Claude write an algorithmic philosophy (a manifesto for the piece) and then suggests techniques that depend on its theme.

If the philosophy is about organic emergence, Claude is told to consider:

- elements that accumulate or grow over time
- random processes constrained by natural rules
- feedback loops and interactions

If it is about mathematical beauty, the suggestions are:

- geometric relationships and ratios
- trigonometric functions and harmonics
- precise calculations creating unexpected patterns

These are things to consider, not a fixed recipe. The skill says the philosophy should dictate what to build and that the algorithm does not come from a menu of options.